**Should every 401 send my customer back through the linking flow?**

*Our handler for Claude Platform linked billing (beta) treats any 401 `authentication_error` on a customer's access token as "start over" and asks them to approve our app again. That seems like the safe default, right?*

It's more than most cases need. A 401 on a customer's token is normally handled by resending with their newest access token or by refreshing the OAuth tokens. Link the customer again only when one of these is true:

- Their user profile shows as **Unlinked**.
- You hold no refresh token for them.
- You tried the refresh and it returned `invalid_grant`.

When none of the three applies, your handler should use the newest token or refresh, and leave the customer out of it.